**Q: My Azure token request uses `resource=api://<APP_ID>`, so the `audience` in my Anthropic federation rule should be that same URI, right? And which claims should the rule check?**

Not for v2.0 Microsoft Entra tokens. There, the rule's `audience` is the client ID of the app registration that represents the Claude API audience: the bare `<APP_ID>` GUID. Decode a real token and copy its exact `aud` value.

For a managed identity, match two claims: `oid`, the identity's object ID, and `tid`, your tenant ID. The `match` block of the Workload Identity Federation rule looks like this:

```json
"match": {
  "audience": "<APP_ID>",
  "claims": {
    "oid": "9f8e7d6c-1a2b-3c4d-5e6f-...",
    "tid": "<TENANT_ID>"
  }
}
```